**My tool schema has integer properties `a` and `b`. Quickest way to get them as Go ints?**

Unmarshal the call's raw input into a small struct whose `json` tags match the property names. In a manual tool loop with the Claude Go SDK, inside the `anthropic.ToolUseBlock` case of a type switch on `block.AsAny()`, import `encoding/json` and write:

```go
var in struct {
    A int `json:"a"`
    B int `json:"b"`
}
if err := json.Unmarshal([]byte(variant.JSON.Input.Raw()), &in); err != nil {
    log.Fatal(err)
}
```

`variant` is the type-switch variable, and `variant.JSON.Input.Raw()` returns the arguments as a JSON string, hence the `[]byte` conversion. Afterwards `in.A` and `in.B` hold the numbers. Don't expect them from `block.Input` directly: that field is a `json.RawMessage`, not a parsed value.